A logistics firm wants Claude to summarize shipment notes. Its web front end is written in PHP, its routing service in Go, and a newer tracking component in Rust. A developer has begun hand-writing an HTTP wrapper around `https://api.anthropic.com` for each codebase, believing that ready-made libraries exist only for Python.

All three languages already have one. Client SDKs for the Claude API are available in Python, TypeScript, C#, Go, Java, PHP, Ruby, and Rust. The Rust SDK is in beta, which the team should weigh when planning the tracking component.

The developer can drop the wrappers and adopt the PHP SDK, the Go SDK and the beta Rust SDK in their respective projects. The overview of the client SDKs is at `https://platform.claude.com/docs/en/cli-sdks-libraries/overview`.